Local session transcripts in the Compliance API record sessions on users' machines, and a Claude Enterprise organization's customer-managed encryption key (CMEK) encrypts them. If that key can't be used, the messages endpoint answers with 503 Service Unavailable and returns no transcript content. Listing is unaffected at the metadata level: session metadata is still listed.